Two routes lead to self-hosted Claude Managed Agents, depending on what your organization already has. Members of a Claude Console organization with existing access sign in at https://platform.claude.com, then switch to that organization. Anyone without such an organization has to ask for access, and that request goes to the Anthropic account team.